**Claude Tag import in Terraform, start to finish**

> Could someone walk me through the whole import sequence? I keep finding fragments and want the order right.

Importing preserves the stored settings of a channel already set up in Claude Tag (Claude in Slack). Begin with an `import` block holding the channel's `slch_` ID rather than a hand-written resource block:

```hcl
import {
  to = anthropic_beta_claude_tag_slack_channel.incidents
  id = "slch_011CZkZmRt4vNq8sHbYw2KdX"
}
```

1. Run `terraform plan -generate-config-out=channel.tf`, which writes the resource block with the stored settings into `channel.tf`.
2. Review those generated settings.
3. Run `terraform apply`.
4. Delete the `import` block afterwards if you like.

Workspaces are imported the same way. Anthropic's provider relies on the Claude Tag API, in beta and limited to Claude Enterprise organizations.